Every lookup by the breed-information helper in a pet adoption matcher comes back as an error. The developer assumed that a helper with no usable sites would simply lose its web tool, so the repeated failures look like a bug.

The behavior is defined. In a multiagent session of Claude Managed Agents (beta, header `managed-agents-2026-04-01`), an agent in the `predefined_agents` list of `subagents` reaches only hosts covered by all `allowed_domains` lists that apply to it. When those lists share no domain, `web_search` or `web_fetch` stays available to the agent, but each call fails. The error code is `url_not_allowed`, and its text includes `no domain is permitted`. The tool description gives the model the same information.

Seeing that phrase, the developer should compare the helper's list with the session agent's list and move the helper's entries inside it.